Ordering for a flat 60 days means running short, every cycle, by however long the lead time is. Stock that arrives must carry the business until the following order arrives, so the lead time has to be part of the calculation. An item with a 3-day lead time selling 4.1 units a day over 28 days is therefore sized for 63 days (60 + 3), or 258 units. That reasoning and that example come from the velocity and reorder reference of the inventory-planner skill in Anthropic's small-business plugin.